# Questions about the limits of REVIEW.md in Claude Code's Code Review

`REVIEW.md` is the file at a repository's root that gives review-only instructions to Code Review, the Claude Code feature that reviews pull requests.

**Does the file need a particular structure?**
No. It is freeform Markdown, so headings, paragraphs and bullet lists can be arranged as the team likes.

**Can it rearrange how the review is laid out?**
It can't. `REVIEW.md` affects what a review finds and what it reports, and it leaves the format of the review untouched.

**How do I make reviews more thorough?**
Thoroughness is governed by the review level, so ask an Owner to change it.

**How do I change when reviews run?**
That is the **Review runs** setting, and an Owner is again the person to ask.

**Some findings are simply wrong. Can the file help?**
Yes. Add an instruction that requires evidence before that class of finding is posted. If reviews guess what code does from how things are named, write:

```markdown
Behavior claims need a `file:line` citation in the source, not an
inference from naming.
```

**Does every instruction work wherever I put it?**
Not all of them. Some instructions need the root `REVIEW.md` on a protected default branch, so merge the file at the root and then protect that branch.